**Reach of an Admin API key with the project tag scopes**

An Admin API key that holds the project tag scopes can read and set tags on projects throughout its organization, including private ones. The exception is projects for which the request returns a `404` error. People working in claude.ai have narrower access, because setting a project's tags there is limited to those who can edit the project. Project tags in the Claude Admin API are in beta.